`_template/README.md` and `_template/PREFLIGHT.md` are the two template files that govern new entries in Anthropic's GitHub repository anthropics/claude-code-playground. According to the repository's `CLAUDE.md`, a new entry starts from `_template/README.md` and must satisfy every item in `_template/PREFLIGHT.md`. The same instruction covers placement: each entry goes in its own folder under the matching directory, and the directory map in the repository's `README.md` shows which directory matches.